**Can Claude coordinate several pieces of work inside one project? I administer Claude Desktop on third-party (3P) and can't find anything like that in our projects.**

The feature is the project chat, and you don't see it because it is off until an administrator turns it on. Set `projectCoordinatorEnabled` to `true` in the configuration source that applies on the device. Two other conditions have to hold: the app must be Claude Desktop 18.57950.1 or later, and tasks must run on the device.

Once all three are met, each project gets a project chat. In that chat, Claude starts a thread for each piece of work and reads what the threads write. With the key unset, projects have no project chat.